A release coordinator hears two complaints in one morning. One developer says nothing is waiting to merge, yet her change isn't on the target branch. Another says his change keeps getting kicked out of line and put back. The coordinator wonders whether these belong to the same kind of problem.

The fictional example triage reference for merge queues in Anthropic's anthropics/oncall-kit repository groups both under one failure class. It lists four symptoms:

- Pull requests (PRs) are stuck in the queue and queue depth is growing.
- The queue moves slowly, with wait time elevated and throughput "normal-ish".
- The queue is empty, but merges still don't land on the target branch.
- One PR cycles, repeatedly evicted and re-queued.

The first complaint matches the third symptom and the second matches the fourth, so both begin with the first checks in `skills/triage/references/merge-queue.md`.